A locksmith named Carmen keeps getting inquiries from towns she would never drive to, and some of her regulars mention seeing her "new customer" ads over and over.

The Change Playbook of the ad-manager skill in Anthropic's small-business plugin lists three targeting changes worth making. The first is narrowing geography to the area the owner actually services. Money spent on people 90 minutes outside the service radius is pure waste, and the playbook calls this the single most common fixable leak in local accounts. The second is excluding existing customers from acquisition campaigns, the ones meant to win new business. The third is widening an exhausted audience when frequency, how often the same person sees an ad, is above 4, since a broader audience beats a new creative on a burnt one.

The first two match Carmen's complaints. Each would be proposed separately and need its own yes.